Prefill support in the Claude API depends on the model. A prefill is an `assistant` message placed last in `messages` for Claude to continue. Claude 4.5 and earlier models accept one unless the model is retired on the platform being used, in which case all requests to it fail. Every other model returns a 400 error for a prefill, so requests to those models need an alternative.